**Q: I work in the Azure portal, not a local terminal. How do I make the key for Claude from there, and what changes if I need RSA?**

Open Cloud Shell, switch it to Bash, and create the customer-managed encryption key (CMEK) with this command:

```bash
az keyvault key create \
  --vault-name <your-vault-name> \
  --name <your-key-name> \
  --kty oct-HSM --size 256 \
  --ops wrapKey unwrapKey \
  --tags anthropic-org-<ORGANIZATION_UUID>=true
```

The result is an AES key, which requires a Premium Azure Key Vault. It's limited to wrapping and unwrapping and carries the organization tag. Use a key name that's unused in the vault and your lowercase Anthropic organization ID.

For RSA, only two flags change: `--kty RSA-HSM --size 3072` in a Premium vault, or `--kty RSA --size 3072` in any vault.